Kofi is trying out a third-party Model Context Protocol (MCP) server he found that morning. A program once scrambled his terminal by printing control characters, so he usually redirects unfamiliar output to a file and opens it in an editor.

In the MCP Inspector's TUI client, the Inspector's terminal interface, that precaution is built in for server-supplied text. Everything the TUI shows from a server has its terminal control characters escaped and displayed as visible text. This covers names, descriptions, results, resources, and error messages, so a server can't rewrite the terminal.

Kofi can open the Tools tab with `t`, read the descriptions, and view results on screen. If a tool description contains control characters, they show up as visible escaped text rather than acting on his display.